Multiplying users affected by frequency by severity yields an impact score for a product opportunity. That score is one of four dimensions, and it sits beside evidence strength, strategic alignment with company strategy and product vision, and feasibility, which covers technical feasibility, resource availability and time to impact. Together the four form the opportunity scoring matrix used by synthesize-research, a skill in the product-management plugin that Anthropic keeps in its knowledge-work-plugins repository.